Once the dispatcher, which manages sandboxes, and the sandbox pods are gone, a Kubernetes upgrade of self-hosted Claude Managed Agents scales the servers to zero and waits up to 90 seconds for their pods to be deleted:

```bash
kubectl -n cma-server scale deployment/$server --replicas=0
kubectl -n cma-server wait --for=delete pod -l anthropic.com/role=server --timeout=90s
```

The first command needs the server Deployment's name, which you look up beforehand:

```bash
server=$(kubectl -n cma-server get deployment -l anthropic.com/role=server -o jsonpath='{.items[*].metadata.name}')
```

Confirm which cluster `kubectl` points to if nothing ends up in `$server`.